Creating a self-hosted Claude Managed Agents environment yields an `env_...` ID, but the worker that executes tools on your infrastructure needs a credential as well. You obtain it by opening that environment's page in the Console and generating a key there, then you start the worker. The generated value begins with `sk-ant-oat01-`, is called the environment key, and goes into the variable `ANTHROPIC_ENVIRONMENT_KEY`.